Whether you can restore lost IAM roles yourself depends on how the Amazon S3 bucket was set up for customer-owned storage in the Enterprise Frontier Safeguards (EFS) beta. The roles must match their earlier form exactly. A CloudFormation stack must not be deleted, updated or joined by a second stack; call your Anthropic account team right away. The same urgent call applies when the original folder is missing. If you still have that folder, rerun the apply command printed in the setup file's header with unchanged region and values, which is the Terraform path.